**Claude Code surfaces and the shared engine**

A surface is one of the places where Claude Code, Anthropic's agentic coding tool, runs: the Terminal, VS Code, JetBrains, the Desktop app, or the Web. All five connect to the same underlying Claude Code engine. Because of this, a repository's CLAUDE.md files (markdown instructions that Claude Code reads at the start of every session), its settings, and its MCP servers (Model Context Protocol connections to external data sources) work across every one of them.